# Interface copy: confirmation dialogs for ending a session

This is the wording for an admin screen built on Claude Managed Agents (beta), with notes for the engineers who wire it up.

## Delete dialog

> **Delete this session permanently?**
> Files that the session created will be erased with its filesystem. Download the ones you need first. Files you uploaded through the Files API will remain, as will your agents, environments, skills, vaults and memory stores.

*Note on the file list.* The dialog shows the session's files with a refresh control. A file written at the close of the final turn can take a few seconds to appear after the session turns `idle`, so add this line: "Just finished? Check that every file you expect is listed before you continue."

*Note on open workflow runs.* If the delete succeeds while runs are open, the platform sends no `workflow_run` event for their end. The screen must clear its run indicators when the delete succeeds and must not wait on such an event.

## Archive dialog

> **Archive this session?**
> It will accept no new events. Its history will be kept.

*Extra line when a run is open:* "Archiving may fail, or it may end the workflow run in progress. Stop the run or let it finish first." The failure case is a 400 error.

## Both dialogs

Disable the confirm button while the status is `running`, because such a session can be neither archived nor deleted. Offer an "Interrupt" action that sends a `user.interrupt` event by itself, and re-enable the button at `idle`.